**Lindy as 24/7 first-line support for a productivity tool**

Lindy, an AI agent automation platform powered by Claude, was used by a bootstrapped productivity tool to provide 24/7 first-line support. According to Anthropic's Lindy case study, the company's AI agent resolved over 70% of routine tickets. Its support team could then focus on product feedback, customer success initiatives, and sensitive situations that need human involvement.